# Decision guide: which Claude Agent SDK session operation fits the need?

The Claude Agent SDK saves each conversation, called a session, as a JSONL transcript on disk. Its session management functions (Python package `claude-agent-sdk`, v0.1.51 or later) operate on those files. Match the user's request to an operation below.

**"Should I parse the transcript files myself?"** There is no need. The SDK's functions read transcripts back and organize them, which removes both the custom parser and the manual walk through `~/.claude/projects/`.

**"Show me my past conversations for this project."** List them with `list_sessions()`. Listing supports pagination and returns metadata such as branch, title and last-modified time. It involves no API call and no subprocess, and because only file stats plus the start and end of each transcript are read, a directory with hundreds of files remains quick to list.

**"Let me reread what the agent said last week."** Read the stored session's messages into the UI with `get_session_messages()`. The agent does not have to be spawned for this, since the content comes from the transcript.

**"My history is getting hard to navigate."** Rename, tag and filter sessions so that users can organize them.

**"I want to try a different direction from the middle of that chat, but keep the original."** Fork the session. A fork can start at any point, and it resumes as a live `query()` call while the original conversation stays available.

| Need | Operation | Runs the agent? |
|---|---|---|
| Fill a sidebar | List | No |
| Display an old conversation | Read messages | No |
| Branch and continue | Fork, then resume with `query()` | Yes, on resume |